On an open-source mapping library, a pull request with AI-written commits shows four approvals, yet the gate says more are needed. Maintainer Ingrid looks closer: one reviewer approved twice, one is a visitor without write access, and one is an AI bot.

Agent Approval Check, the GitHub Action in anthropics/claude-code-action, counts distinct human approvals. It takes the latest `APPROVED` review per login, so approving twice counts once. It adds any `/approve <head-sha>` comment whose SHA matches the pull request's current head commit. Only users with write access to the repository count, and the action verifies this for each user through the collaborators permission API. Agent logins and excluded-bot logins never count. In Ingrid's case only the repeat reviewer qualifies, which gives one approval. Reaching the default `required_approvals` of `2` takes another person with write access.